**Q: Since TRES Finance onboarding is an ordered eight-step pipeline, I assume every step is mandatory?**

No. The `tres-onboarding` skill in the TRES Finance plugin for Claude Code works through its steps in order, but you can skip any step that is not relevant to your entity. Its examples include:

- Skipping Step 3, balance validation, when there are no EVM wallets.
- Skipping Steps 6-7, the export of unidentified addresses and the import of contacts, when you have no need for contacts right now.
- Skipping Step 8, rollup rules, when there are no high-volume wallets.

The instruction to Claude on this point reads: "Always respect the user's choice and move to the next step."